**More than five of every six input tokens, at the median**

A typical production agent on the first-party Claude API drew 84.2% of its input tokens from the prompt cache, and the top quarter drew 91.7% or more. Coding stood out too: roughly 72% of coding organization-days (one organization's traffic for one day) reached at least 80%. These numbers cover direct API traffic for the two weeks ending August 23, 2026, with Anthropic's own internal organizations removed. The metric behind them is cache-read share, the proportion of input tokens that agent loops read from the prompt cache.